The account Owner of a design studio's Claude Team plan is preparing an export of the organization's data. One designer mentions that she often uses conversations that never appear in her own list of chats, and the Owner wonders whether the export will have gaps.

The designer is describing incognito chats, temporary conversations that aren't saved to the user's chat history or to Claude's memory. On Team and Enterprise plans, these chats are included in the organizational data exports available to account Owners.

The Owner can expect incognito chats to be covered by the export, and the designer should know that a chat missing from her history is not hidden from it. On these plans, incognito chats are retained for 30 days for safety, or longer in accordance with the organization's data retention policy.